**My request to revoke a Claude API key failed with a server error in the 500 range. I assume the key is dead anyway and only the response got lost?**

Don't assume that. When the Revoke API Key endpoint, found in the beta organization part of the Claude API, returns a 5xx error, the API key might still work. The fix is to repeat the same call:

```
POST /v1/organizations/api_keys/{api_key_id}/revoke
```

If you automate revocation, handle a 5xx response by sending the request again instead of recording the key as disabled. A revocation that goes through is permanent: the key's `status` changes to `archived`, and requests that use the key are refused.